One of Yusuf's three published pages is final, and he, a QA engineer, wants Claude to quit answering comments there while staying active on the other two. The pages are Claude Code artifacts, live web pages on claude.ai that Claude Code v2.1.228 or later watches for comments after publishing. He runs `/tasks`, presses `Enter` on the **System tasks** row to list the watches Claude Code started on its own, and stops the task for the finished page. Claude stops replying on that artifact.

This stop is hard to reverse. Publishing the artifact again doesn't start replies again, and the stop still applies when he resumes the session later. He can ask Claude to resume replies on that artifact, but Claude can't always do so.